A product manager for a tutoring app wants a weekly count of how many agent sessions were opened and how many were later archived or deleted. So far a developer has tallied them from scattered application logs. The compliance activity feed of the Claude API, `GET /v1/compliance/activities`, records agent session events on the API platform, with types that include `platform_agent_session_created`, `platform_agent_session_archived` and `platform_agent_session_deleted`. Each of the three carries a required `session_id` string in the form "session_01HX...".

```
GET /v1/compliance/activities?activity_types[]=platform_agent_session_created
```

The developer requests each type and joins the results on `session_id` to follow one session from creation to archiving or deletion. For a complete count, the job continues paging until `has_more` is `false`, since a page may hold fewer than `limit` activities while more remain.